**Filling in a model lifecycle table for our wiki. What date goes in the "deprecation announced" cell for Claude 1?**

Enter September 4, 2024. That is the date of the Claude Platform release note in which Anthropic announced the deprecation of the Claude 1 models.

If your table has a separate column for retirement, it takes a different date. Anthropic retired the Claude 1 and Instant models on November 6, 2024, about two months after the Claude 1 deprecation was announced. The two events were reported separately, so a row for Claude 1 would read: deprecation announced September 4, 2024, retired November 6, 2024.